Two weeks into the job, a junior developer is paged for checkout timeouts. She has two questions before she starts digging: is this connected to other problems, and has something like it happened before?

PagerDuty's API has a separate endpoint for each question, both listed in the endpoint reference of the `pagerduty-api` skill in Anthropic's `claude-tag-plugins` repository:

```
GET /incidents/{id}/related_incidents
GET /incidents/{id}/past_incidents
```

The first returns related incidents that are ML-grouped, meaning that machine learning put them together. The second returns past similar incidents, which answers her question about history. Both paths sit under the incident she is working on, so she substitutes that incident's ID for `{id}` in each call.